**What replaces low `temperature` for consistent output on Claude Sonnet 4.6?**

We've run a classifier on Claude Sonnet 4.6 with a lowered `temperature` so its answers vary less. Surely Claude API version `2026-10-21` has a new knob for the same thing?

**Answer:** It doesn't. Claude Sonnet 4.6 is one of the models that accept non-default sampling values, but a `2026-10-21` request that sends `temperature` returns a 400 error. Once you drop it, the request samples at the default of 1.0, and the consistency effect of the lower value is lost. No other setting substitutes for it.

You have two choices for any request that depends on a non-default `temperature`, `top_p`, or `top_k`: stop sending the parameter, or leave that request on API version `2023-06-01`.